**Breakout rooms and UI modes in the Zoom Windows Meeting SDK**

Breakout room functionality in the Zoom Windows Meeting SDK works with both Default UI and Custom UI. That statement comes from the overview of the breakout rooms guide in the partner-built Zoom plugin, part of Anthropic's knowledge-work-plugins repository on GitHub. The guide makes the point before it introduces the breakout room roles and its C++ examples, so the feature is not presented as tied to only one of the two UI modes.